An IP allowlist, if your organization has one, adds a step to a Claude Enterprise MCP tunnel setup: an Owner must add the egress address of the deployment or of its forward proxy. Separately, the firewall has to allow DNS and outbound connections on TCP 443 to the required hostnames. Networks that have a forward proxy set it up ahead of the tunnel. Skip that proxy step when it's already done for this install, or when you're adding a host by copying the first host's files.